**Q: I already set up another claude-for-legal plugin. I assume the legal-clinic one can reuse what I told it about our organization?**

It can, through a company profile shared across the claude-for-legal plugins. The legal-clinic cold-start-interview skill looks for it at `~/.claude/plugins/config/claude-for-legal/company-profile.md`. If the file exists, Claude reads it and shows a one-line confirmation, with the option to say 'update' to change it. Once you confirm, Claude skips the company questions and goes straight to the plugin-specific ones. If the file doesn't exist, Claude asks the company questions and saves the answers using the template at `references/company-profile-template.md` in the plugin root, so the other legal plugins can read it and skip those questions.